Suppose each step of a task depends on the one before it, or the whole task fits inside one context and has no long tail of cost. On earlier Claude models, the better setup in all such Anthropic measurements (DeepWideSearch and the harder BrowseComp set) was a single model with its effort turned down. That lone model beat the same model delegating to cheaper workers, the design known as the orchestrator strategy, and outside researchers working independently have reported a matching pattern.